**I've done a few model selections myself. How did Scribd judge whether AI-written metadata was any good, and did its criteria change along the way?**

People did the judging. Anthropic's case study on Scribd, Inc. describes extensive human-led evaluations of the AI-generated metadata, which is the descriptive information, such as descriptions, produced for user-uploaded documents. The team relied heavily on Scribd's content operations department to assess quality. The criteria did shift: once the team had narrowed down its model options, attention moved to scaling, throughput and cost. Scribd, Inc. came out of that process choosing Claude.